Handing a speed-up project for a conference scheduling bot on the Claude API to a colleague, an engineer lists what must be on paper before testing starts. The project is a measured latency search, which compares many latency changes on an eval.

Her list begins with five decision rules: the wait and its percentile, what clears the quality bar, the cost limit per task, what counts as a difference in seconds, and how a tie is settled.

Three more items are settled alongside them. One is whether some tasks are set aside for the final re-run, the fresh pass that produces the reported numbers. Another is the total concurrency, fixed for the whole search unless concurrency or items per request is the lever. The last is what happens if the baseline, the current setup, fails the quality bar.